Porting a chess-coaching bot to a second programming language has left its developer juggling browser tabs, pasting SDK pages into her coding session whenever she needs Claude to write a call to the Claude API.

Anthropic publishes an open-source Agent Skill for this, the Claude API skill. An Agent Skill is a package of instructions and resources that Claude uses automatically when it is relevant to a request. This one provides Claude with up-to-date API reference material, SDK documentation and best practices for eight programming languages.

There are two ways to get it. It comes bundled with Claude Code, so if she works there she already has it. It is also available for installation from Anthropic's skills repository at https://github.com/anthropics/skills. It is separate from the pre-built document Skills (PowerPoint, Excel, Word, PDF), which Claude Code does not offer.